Why did a brief Claude response stop without anything to resume it with, even though the request sent `resumption-2026-10-08`? Short responses might not be given a token. Compaction requests go further and are never given one, and other conditions can block a token too. An application therefore can't count on a resumption token at every stop when it uses the Resumable Messages beta.